**`invalid_request_error` after changing the computer tool type**

*I swapped my old computer tool's type for `computer_toolset_20260801` and kept the name and screen size fields, since surely Claude needs my resolution. Now the request fails. Why?*

The toolset entry rejects five parameters from earlier tool versions, and any one of them makes the Claude API return an `invalid_request_error`:

* `name` is gone because the toolset version fixes the member tool names.
* `display_width_px`, `display_height_px` and `display_number` are gone because coordinates are always in the pixel space of the screenshots you return.
* `enable_zoom` is gone because `zoom` is now a member tool, on by default, that you control through `configs`.

Delete all five. If you want zoom off, write the entry this way:

```json
{
  "type": "computer_toolset_20260801",
  "configs": { "zoom": { "enabled": false } }
}
```